Collecting an agent's written answer into one string, for example to log a code review from a Claude Managed Agents session, means picking out the right events and then the right blocks. The words are in `block.text` on content blocks of type `"text"`. With the beta API of the TypeScript SDK, those blocks arrive in the `content` of events whose type is `agent.message`.

```typescript
const stream = await client.beta.sessions.events.stream(session.id);
let reply = "";
for await (const event of stream) {
  if (event.type === "agent.message") {
    for (const block of event.content) {
      if (block.type === "text") reply += block.text;
    }
  }
}
```